**Naming files and log prefixes for Managed Agents code in Claude quickstarts**

When a quickstart in anthropics/claude-quickstarts needs a file name, identifier or log prefix that refers to Claude Managed Agents, the product name gets spelled out. A log line starts with `[managed-agent]` and a TypeScript file is called `managed-agents.ts`; the shortened forms `[cma]` and `cma.ts` are not allowed. Comments and written prose use "Claude Managed Agents" or "Managed Agents". All of this follows from one rule in the repository's CLAUDE.md, which bans the acronym "CMA".